Message `msg_1234ABCD` is viewed by Anthropic's Safeguards team during a safety review, and Access Transparency, which logs human access to covered content, records the view. An excerpt of that example record from the Compliance API Activity Feed follows:

```json
"id": "activity_013b013744txqZtFHLUaRqLr",
"resource_details": { "type": "message", "id": "msg_1234ABCD" },
"accessor_department": "Safeguards",
"reason_code": "safety_review",
"transparency_log_leaf_index": 41
```

The last line places the record in the organization's transparency log (beta). Even in its complete form, the example has no `workspace_id`, `workspace_uuid`, `user_profile_id`, or `resource_details.parent`. Its activity type is `anthropic_access`.